Checking a payment before moving any money is the core of one of Anthropic's sample skills. The skill screens the transaction against sanctions lists, verifies jurisdiction allowances, assesses risk level and documents its decision. Only a transaction that passes is processed; one that does not is flagged for review and gets a compliance case. Every check and decision goes into an audit trail. "The Complete Guide to Building Skills for Claude" presents this payment-processing skill as its example of the domain-specific intelligence pattern.